A sales representative who covers towns across India by rail wonders what he would actually get by adding an Indian Railways plugin to Claude. He wants to know where its answers come from and which parts of a trip it handles.

The RailCore plugin for Claude connects to the RailCore server and installs three skills, one for each of three parts of a trip. The skill `plan-train-journey` covers planning a journey, `travel-day` covers the day of travel, and `track-my-trip` covers tracking a trip. For the representative this maps onto his routine: choosing a train before a client visit, getting help on the morning he leaves, and following a booking in between. All three come included when RailCore is added to Claude.